A developer at a language-tutoring startup reads about an experimental Claude capability and wants to try it in her practice-conversation app before it joins the standard API. She wonders how a request opts in.

The Claude API handles this with beta headers. They open up experimental features and new model capabilities ahead of their arrival in the standard API. There are two ways to opt in. In a raw HTTP request, she adds the `anthropic-beta` header:

```http
anthropic-beta: BETA_FEATURE_NAME
```

With a client SDK, she passes the name through the `betas` parameter instead. Either way, she should copy the exact beta name from the documentation of the feature she wants. An invalid name, or a beta her organization cannot access, produces a `400` error.